**For a React Native Zoom app where staff start scheduled meetings as host, I just call `joinMeeting` like an attendee would, right?**

No. In the React Native Meeting SDK reference of the partner-built Zoom plugin (in Anthropic's knowledge-work-plugins repository), `joinMeeting` is the call used in the customer-facing attendee scenario. Hosting is described separately, as the mobile host operations app. There, an authenticated operator starts scheduled sessions from mobile. The backend retrieves the host's ZAK, a Zoom access token, via Zoom APIs, and the app then uses `startMeeting` with `zoomAccessToken`. The token retrieval happens on the backend, and the start call happens in the app.